**Q: I'm new to building analytics agents. Am I right that Anthropic's warehouse skill template gives each business area its own reference file?**

Yes. In the warehouse skill template from Anthropic's June 3, 2026 article on self-service data analytics with Claude, the Knowledge Base Navigation section holds one entry per business domain, a few dozen in all. Every entry points to a file named on the pattern `references/[domain].md`. An entry can also state the kinds of questions the domain serves, name its key tables, and link a dashboards catalog named like `references/[domain]_dashboards.json`. The first placeholder entry reads:

```
### [Domain A] → `references/[domain_a].md`
- **Use for**: [kinds of questions]
- **Key tables**: [...]
- **Dashboards**: `references/[domain_a]_dashboards.json`
```